Do you have to add a beta header by hand when using Claude Managed Agents through an Anthropic SDK? Managed Agents is in beta and does require one, but the SDK fills it in for all calls under these prefixes:

```text
client.beta.agents.*
client.beta.environments.*
client.beta.sessions.*
client.beta.vaults.*
```

Agents, environments, sessions, and vaults are therefore all covered. The required value that the SDK sets is `managed-agents-2026-04-01`.